**Q: I found a bug in Claude for Foundation Models and already have a fix on my fork. It's open source, so I should just send a pull request, right?**

File an issue instead. The Swift package, which connects Claude to Apple's Foundation Models framework, is licensed under Apache 2.0, but external pull requests are not being accepted while it is in its beta period. Bug reports are welcome, and GitHub issues are the channel for them. The tracker lives in the `ClaudeForFoundationModels` repository at https://github.com/anthropics/ClaudeForFoundationModels. Describe the bug you hit there so that the report reaches the project through the route it accepts during the beta.